**Pairing and access in Claude Tag**

Pairing links a Slack workspace to a Claude organization and grants Claude Tag no one's existing access. It takes nothing from the Slack admin who installs the app, the Owner who redeems the code, or any workspace member's connected tools. What it creates is a new participant in Slack, tied to your Claude organization, with no access to external systems until an Owner adds connections. On Enterprise, a Claude Tag admin or a channel manager can add them too.